Adding notes, moving stages and sending emails can all be done directly from a Claude conversation when the Ashby plugin is connected, according to the plugin's page in the Claude marketplace. Alongside these actions, the same Ashby connection lets the user put questions to Claude and explore their hiring data in depth.